Priya, a product manager at a furniture retailer, wants to know which abilities her team can add to its agents before she plans the next quarter. The anthropics/commerce-agents reference defines ten flows, each an area of work that the `/add-commerce-flow` command in the commerce-builder Claude Code plugin can add to an existing agent.

The five shopping flows are `search-discovery`, `planning-goals`, `purchase-research`, `memory-personalization` and `customer-care`. The five merchant flows are `performance-insights`, `catalog-listings`, `inventory-operations`, `pricing-promotions` and `marketing-campaigns`.

Each group has its place: a shopping flow goes into a shopping agent, and a merchant flow goes into a merchant agent. Priya does not need to memorize the names. When the command runs without a recognized flow name, it tells Claude to list all ten with one line each, shopping and merchant flows separately, and ask which one is wanted.